**What each listed plugin marketplace reports about itself**

For every marketplace in a Claude Enterprise listing, the Plugins API reports its identity (`id`, `name`), when it was created (`created_at`), whom it belongs to (`owner`) and where its Plugins come from (`source`). Synchronization from a Git repository is covered by `sync_status`, `last_sync_ended_at` and `last_sync_read_sha`. The organization-wide setting for Plugins without their own is `default_installation_preference`. A last field, `type`, never varies from `"plugin_marketplace"`. Together these ten fields form the plugin marketplace object that List Plugin Marketplaces returns.